A first-time contributor is about to open a pull request and asks where an automated reviewer's remarks would appear: next to the code, or in the main conversation. If the review follows the `review-pr` command from the GitHub repository anthropics/claude-code-action, the placement depends on the kind of remark. The command file, `.claude/commands/review-pr.md`, gives Claude these instructions:

```
Provide feedback using inline comments for specific issues.
Use top-level comments for general observations or praise.
Keep feedback concise.
```

A specific issue is meant to arrive as an inline comment, one placed on the code itself. A general observation, or praise for the work, is meant to arrive as a top-level comment on the pull request as a whole. In both places Claude is told to keep the feedback concise, so the contributor should check the inline comments for particular problems and the top-level comments for broader remarks.